**Q: My agent on Claude Opus 5.5 pulled an API key into the chat history. Can I just redact it and carry on?**

Redacting the text is only half of the job. Claude Opus 5.5 has preserved thinking, the mechanism that determines which thinking blocks from earlier turns the model can use when you send them back. When you remove secrets, personal data, or injected text from the history, also remove every thinking block that comes after the first place that material appears. Claude Opus 5.5 then works without that reasoning.

A related rule covers input: if a file is one your user wouldn't expect Claude to trust, send it only in a `tool_result` block.